On a team building a TypeScript dashboard, Jun has noticed a pattern. When he remembers to ask Claude Code for strict mode, he gets it. His teammates don't always ask, and Jun wants the preference to apply across the whole project without anyone having to mention it.

The instruction belongs in the project's CLAUDE.md file. CLAUDE.md holds standing instructions for Claude Code, and it loads into every conversation, always. Jun adds a line such as:

```
Use TypeScript strict mode.
```

He had considered making it a skill, Claude Code's form of on-demand expertise, but a skill's instructions join a conversation only when Claude matches a request to that skill. Strict mode is a project-wide standard that matters whenever code is written, so it needs the feature that is always loaded.